Placing your Sealed Safety Data bucket beside existing Amazon S3 buckets is allowed, since a cloud account with other buckets in it can be used. Anthropic still advises a different arrangement for customer-owned storage in the Enterprise Frontier Safeguards beta. If you can, pick an account whose only bucket is this one and which has never served another Anthropic organization's customer-owned storage. Anthropic calls this choice a dedicated account.